Match recaps for an amateur football league come from a script on the Claude API, and its author wants them posted sooner after the final whistle. He has a stopwatch but no way to tell whether a faster version gets scores or scorers wrong.

What he lacks is an eval, a repeatable check of output quality on the project's own tasks. Where a project has none, this command builds one:

```
/claude-api build-eval
```

Latency work depends on it because no latency lever on the Claude API is free. A change counts as a win only when the eval shows quality held and a measurement shows the wait fell on this workload, with caching, streaming and limits included. Until the eval exists, his changes are proposals, and any timings he records are labeled "quality not checked."